**What will our staff actually see when they click "Sign in with your organization" in Claude Desktop connected to Claude for Government? I need to write a help-desk note.**

Choosing **Sign in with your organization** makes Claude Desktop ask the Claude for Government host to begin a sign-in. The app displays the pairing code it gets back and opens the host's sign-in page in the user's default browser. On that page the user enters their agency email address, and the browser moves on to the sign-in service and then to your agency's identity provider. Once signed in there, the user acknowledges the system-use notification, checks that the code in the browser is the same as the one in the app, and approves.